**Once an attacker has one host, how does Anthropic suggest limiting the blast radius?**

Anthropic recommends authenticating and authorizing every request between services as if it came from the internet. Michael Moore, its Cybersecurity Lead, lays this out in the December 2026 article "Seven security projects for defenders to start now." Services should be isolated by workload identity, with network segmentation as a backstop. Egress, meaning outbound traffic, should be denied by default so that a compromised host has few places to send data. Moore says the agents you deploy should be held to the same standard, with their own identities, narrow permissions, and a sandbox.